**Code review: my teammate swapped `foreach` for `await foreach` in our Claude model listing. Does it matter?**

*We use the Anthropic C# SDK. I looped over `page.Items`, and she changed it to `page.Paginate()`. They look equivalent to me.*

They can return different results. `client.Models.List()` returns a `Task<ModelListPage>`, and once that task is awaited, `Items` holds only the one page you received. `Paginate()` continues through every page, so her version lists all models and yours can stop early.

```csharp
var page = await client.Models.List();

// This page only
foreach (var m in page.Items) { Console.WriteLine(m); }

// Every page
await foreach (var m in page.Paginate()) { Console.WriteLine(m); }
```

Both loops depend on the first line. The task itself is not async-enumerable, so `await foreach (var m in client.Models.List())` is a compile error.